**Sessions in the MCP Inspector web backend**

A session is the form in which the MCP Inspector web backend holds a connection open, and it can outlive the browser tab that opened it. After a tab closes or reloads, the backend retains the session for 60 seconds, which lets a reload or an OAuth redirect pick it back up. It then closes the session, and a stdio server process ends along with it.